Devon tests software for a living and has been handed a Zoom whiteboard integration to review. He wants to know which calls need their input format checked before anyone runs them.

The Whiteboard MCP tools reference in the Zoom plugin, a partner-built plugin in Anthropic's knowledge-work-plugins repository, marks six create and update tools with the same note: "Available on the Whiteboard MCP surface; validate request schema before use". They are:

```
create_a_whiteboard
create_a_whiteboard_by_script
create_a_whiteboard_for_brainstorming
create_a_whiteboard_for_meeting_summary
create_a_whiteboard_for_strategy_analysis
update_a_whiteboard_metadata
```

That is every tool on the Zoom Whiteboard MCP server except `list_whiteboards` and `get_a_whiteboard`, which are marked as covered by the guide's read workflow. Devon's rule for the review follows directly: any call that creates a whiteboard or updates its metadata gets its request schema validated first.